**Claude Fable 5.2 and Claude Opus 5.6: three permitted fallbacks apiece**

Claude Fable 5.2 and Claude Opus 5.6 can each hand a refused request to one of three models, through a `fallbacks` list or a retry that redeems fallback credit on Claude Platform.

| Requested model | Permitted fallback models |
| --- | --- |
| Claude Fable 5.2 | `claude-fable-5-1`, `claude-opus-5`, `claude-opus-4-8` |
| Claude Opus 5.6 | `claude-opus-5-5`, `claude-opus-5`, `claude-opus-4-8` |

The two rows overlap in `claude-opus-5` and `claude-opus-4-8` and differ in the remaining model.